**System text that moves into user messages**

In a gateway log, reminder text that Claude Code first sent with a system role can reappear inside user messages on the next attempt. The cause is an upstream model provider that refused a `role: "system"` entry in the `messages` array. Claude Code makes one retry with the text relocated. If that attempt succeeds, the relocation lasts for the conversation's later requests, ending only at compaction or when the developer runs `/clear`. This is Claude Code's retry without mid-conversation system messages.